**`not_applicable`, `unreadable`, and `not_checked` compared (Inference hooks)**

`not_applicable`, `unreadable`, and `not_checked` are the `sensitivity_labels.type` values other than `found` in an Inference hooks file frame (file checks, beta, Claude Enterprise). `not_applicable` marks a kind of file from which Anthropic doesn't read Microsoft Purview labels, such as an image or text file. `unreadable` means the file can hold a label but something in the file prevented reading one. `not_checked` means Anthropic didn't read the labels or the read didn't finish. A `reason` field accompanies only the last two, and it is `null` when no other reason fits.